**Our team speaks a mix of languages. Which ones can we dictate in with Claude Code's `/voice`?**

Claude Code voice dictation supports 20 languages. Here they are with the codes you can put in the `language` setting:

Czech (`cs`), Danish (`da`), Dutch (`nl`), English (`en`), French (`fr`), German (`de`), Greek (`el`), Hindi (`hi`), Indonesian (`id`), Italian (`it`), Japanese (`ja`), Korean (`ko`), Norwegian (`no`), Polish (`pl`), Portuguese (`pt`), Russian (`ru`), Spanish (`es`), Swedish (`sv`), Turkish (`tr`), and Ukrainian (`uk`).

The setting accepts the language name as well as the code, and you can change it in `/config`. If it holds a language outside this list, `/voice` warns you when you enable it and dictation falls back to English.